Ideas that fall outside a founder's first build (v0) are recorded as soon as they come up, at any point in the session. Each is assigned to v1, v2 or a later numbered version, along with a doc link and the precise mechanism. Write actions with approval gates, network allowlists, vault credentials the founder lacks so far, multiagent stages, self-hosted sandboxes and Dreams memory consolidation all land there. The result should look like planned releases rather than cuts. In Anthropic's launch-your-agent skill for Claude Managed Agents, this file is `NEXT-DIRECTIONS.md`.